The serializer in a museum-loans tracker writes unset fields as `null` rather than dropping them. After a small edit, the agent's list of approved helpers for large jobs was gone.

On Claude Managed Agents (beta), an `agents.update()` that sends the `multiagent_20261001` type to an agent that already has it is merged into the stored block. In that merge, a missing key and a `null` key mean different things. An omitted key keeps its stored value. A key sent as `null` returns to its default, and so does every key nested inside it, so `workflows: null` also resets `workflows.predefined_agents`, the agents a workflow run can use.

Configure the serializer to drop unset fields. When the helpers do need changing, send the complete `predefined_agents` list, because the list sent replaces the stored one instead of being merged with it.